**Q: Need a helper for escaping Zoom meeting UUIDs in URLs. JS and Python, please.**

The Zoom Plugin's API Architecture reference has one for each language. Both encode the UUID twice when it starts with `/` or contains `//`, as the Zoom REST API requires, and encode it once in every other case. JavaScript nests `encodeURIComponent`:

```javascript
function encodeUUID(uuid) {
  // Check if double-encoding is needed
  if (uuid.startsWith('/') || uuid.includes('//')) {
    return encodeURIComponent(encodeURIComponent(uuid));
  }
  return encodeURIComponent(uuid);
}
```

Python nests `quote` from `urllib.parse`, passing `safe=''` on each call:

```python
from urllib.parse import quote

def encode_uuid(uuid_str):
    if uuid_str.startswith('/') or '//' in uuid_str:
        return quote(quote(uuid_str, safe=''), safe='')
    return quote(uuid_str, safe='')
```

The result is appended to a path such as `https://api.zoom.us/v2/past_meetings/`.